A total of 66,631 installs was displayed on the Claude marketplace listing for a plugin that helps developers scaffold Claude Agent SDK projects and verify them against best practices, in either TypeScript or Python. The plugin that showed this number is Agent SDK Dev, which the marketplace also describes as the Claude Agent SDK Development Plugin.